Claude in Microsoft Foundry is a way to reach Anthropic's Claude models through endpoints and authentication that are native to Azure. A developer can send API calls to it in two ways: with one of Anthropic's client SDKs, or with direct HTTP requests such as those made by cURL. Platform features carry over to this route as well, and the 1M-token context window is one example of a feature that is available in Microsoft Foundry.